**Q: Which habits matter most for keeping prompt caching working on the Claude API over time?**

There are three. First, verify cache health again after every change, since a test at setup says nothing about later configurations. Second, learn how a healthy cache loop appears in the usage fields of your responses, such as `cache_read_input_tokens`, so that you recognize a departure from it. Third, when cache reads fall, track down the specific invalidator, meaning the particular change or content that broke the cache. Candidates include dynamic content in the cached prefix, a switch of model, or a mid-conversation change to the top-level effort setting on the Messages API. These habits exist because invalidation tends to be silent.